`MMS200MI_GetItmPrice`, `OIS100MI_SearchQuotation` and `OIS100MI_SearchLine_LimitedOutput` are three Infor M3 transactions that the skills of the Claude for Manufacturing plugin do not call. Without `OIS100MI_SearchQuotation`, quote history comes from prior quotes in documents only. Without `OIS100MI_SearchLine_LimitedOutput`, customer order lines cannot be searched and are taken from delivery lines (`MWS411MI_LstDelLnByOrd`) and the material plan.